A backend developer at a retailer has to hand out addresses for two sets of agent instructions. One sits at the top level, and the other belongs several folders deep under the billing department. He can't tell where the folder's location should stop and the file's own path should begin.

SEP-2640, the Model Context Protocol (MCP) Skills Extension (created 2026-04-23, status Final), splits the address in two: `skill://<skill-path>/<file-path>`. A skill is a directory of agent instructions with a `SKILL.md` at its root. The `<skill-path>` is one or more `/`-separated segments locating that directory. It may be a single segment such as `git-workflow`, or nested to any depth such as `acme/billing/refunds`. The `<file-path>` is the file's path relative to the skill's root, also separated by `/`.

| URI | Skill path | File path |
| - | - | - |
| `skill://pdf-processing/scripts/extract.py` | `pdf-processing` | `scripts/extract.py` |
| `skill://acme/billing/refunds/examples/email.md` | `acme/billing/refunds` | `examples/email.md` |